**Decision guide: delegating work with Claude Code's Agent tool**

The Agent tool can start three kinds of helper. Choose by what the helper should know and how it should report.

| Need | Helper | Condition |
| :- | :- | :- |
| A self-contained task with one answer | Subagent | None |
| Reports through team messages instead of a returned result | Teammate | Agent teams enabled, and the call carries a `name` |
| A helper that knows everything said so far | Forked subagent | Fork mode is on |

A regular subagent gets a separate context window, works autonomously and hands back its final result. Its intermediate tool calls and their outputs stay hidden from the parent conversation. A fork differs in that it begins with the whole parent conversation instead of a fresh start.

**Could the task run long?** Put `maxTurns` in the subagent definition to cap its turns.

**Which tools should a non-fork subagent have?** Two fields in the definition decide:

- To give it every tool available to subagents, set neither field.
- To give it a short list, set `tools`. Enabling `memory` adds Read, Write and Edit to that list.
- To exclude a few tools, set `disallowedTools`.
- If both are set, `disallowedTools` wins, and a tool named in both is dropped.

**Where will approvals appear?** Background execution is the default, except for certain cases that run in the foreground. A background subagent's permission prompt shows up in your main session and identifies the subagent asking. Esc refuses that single call, and the subagent keeps going. A foreground subagent prompts just as the main conversation would, as each tool call occurs.